IG Group's rollout of Claude followed a phased implementation plan that ran from December to April, as described in Anthropic's case study on the company. The plan included tiered training programs and specific adoption targets, with a goal of at least 60% adoption across the organization. The team designed the rollout strategy to maximize adoption and impact.